**Q: Suppose the design step never ran for one RFQ line, and we have no routing at the current revision either. Does the `quote-build` skill in claude-for-manufacturing just stop?**

It degrades rather than stopping. A geometry estimate describes the part as the plant would make it, and `quote-build` normally derives hours from it when no routing exists for that part and revision. The plugin's geometry estimate contract says what happens when a line has neither. After Gate 3 in Chain 1 (the RFQ to quote chain), the hours ladder starts at closed-job actuals if they exist. Otherwise it starts at first principles, which is rung 4, and the result is labelled. The internal sheet also states that the design step did not run and gives the reason.